It is late on Friday, and Fatima, a project lead at a logistics company, has a tidy weekly digest waiting in her team's channel. It lists four items as still open. Her director is waiting, and she is tempted to forward the post as it stands.

The digest came from a Claude Tag routine, a scheduled task in which Claude builds a weekly status from the channel's threads and the tickets and pull requests linked in them. One check belongs before forwarding: Fatima opens the ticket behind each item listed as still open and confirms its state. For her, that means four tickets. If one of them turns out to be closed, she can reply under the post to correct it. The digest is a draft, and it goes to the director once the open items are confirmed.